The issuer field `max_jwt_lifetime_seconds` caps the token lifetime that an Anthropic federation issuer accepts. For Azure managed identities calling the Claude API, three values come up:

| Value | Where it comes from |
| --- | --- |
| 1 hour | The issuer default |
| `7500` | Set by the **Microsoft Entra** tile of the Claude Console's **Connect workload** wizard |
| `86400` | Required by managed identity workloads |

Raising the field to `86400` has a cost, since a leaked Entra token then remains exchangeable for more time.